**Worked example: caching a long legal agreement with the Claude Messages API in Python**

Suppose users will ask many questions about one 50-page agreement. Prompt caching lets the API resume from a stored prompt prefix, so the document belongs in that prefix and the changing question belongs after it. Pass `system` as a list of text blocks, with instructions first and the document last. The document block carries `cache_control`, the marker that sets a cache breakpoint.

```python
import anthropic

client = anthropic.Anthropic()

response = client.messages.create(
    model="claude-opus-5-6",
    max_tokens=1024,
    system=[
        {
            "type": "text",
            "text": "You are an AI assistant tasked with analyzing legal documents.",
        },
        {
            "type": "text",
            "text": "Here is the full text of a complex legal agreement: [Insert full text of a 50-page legal agreement here]",
            "cache_control": {"type": "ephemeral"},
        },
    ],
    messages=[
        {
            "role": "user",
            "content": "What are the key terms and conditions in this agreement?",
        }
    ],
)
print(response.usage.model_dump_json())
```

One breakpoint covers both blocks: the whole system message is cached as a prefix, and the user's question is not cached.

The printed usage changes between the first call and repeat calls:

| Field | First request | Later request within the cache lifetime |
|---|---|---|
| `input_tokens` | User message only | User message only |
| `cache_creation_input_tokens` | Entire system message, agreement included | 0 |
| `cache_read_input_tokens` | 0 | Entire cached system message |

The first call has nothing to hit, so it writes the prefix. Each later call inside the lifetime reads that prefix back and creates no new entry. In both cases `input_tokens` leaves out the instructions and the agreement, because those tokens are counted in one of the two cache fields.